# Briefing: Tools and Fields Behind `/pdf-viewer:sign`

**What it is.** `/pdf-viewer:sign` belongs to the PDF Viewer plugin in the GitHub repository anthropics/knowledge-work-plugins. It adds a visual signature or initials to a PDF by means of an image annotation, which is not a certified or cryptographic digital signature. Its argument hint is `[path-or-url] [signature-image-path]`.

**Opening the file.** The `display_pdf` tool opens the PDF, and an existing `viewUUID` can be reused instead. The tool returns `formFields`, which Claude is told to check for signature-type fields. Fields of that type include the page and the bounding-box coordinates.

**Placing the image.** The placement goes through the `interact` tool, using its `add_annotations` action. The command's example puts a signature on page 3:

```json
{"action": "add_annotations", "annotations": [
  {"id": "sig1", "type": "image", "page": 3,
   "imageUrl": "/path/to/signature.png",
   "x": 400, "y": 700, "width": 150}
]}
```

The annotation's `type` is `image`, and the example also gives an `id`, a `page`, an `imageUrl`, the `x` and `y` coordinates and a `width`. Dimensions are optional, since width and height are detected automatically from the image when they are left out.

**Accepted image locations.** Two kinds of value work in `imageUrl`: a local file path, as in the example, and an HTTPS URL. A data: URI is not accepted. There is also a manual route, in which the user drags the signature image and drops it straight onto the viewer.